**Q: When does the single-agent-loop-kit audit let a subagent keep taking over the conversation completely?**

Only under the `keep` verdict, which Anthropic's single-agent-loop-kit describes as rare. With `keep`, the full handoff stays in place.

Two situations qualify. In the first, the subagent must exchange several messages with the user itself, so it has to hold the conversation. In the second, an outside party controls it, such as another company, a contract or a regulator. A subagent that needs its own context but can work from one brief and hand back a result does not get `keep`; its verdict is `as-tool`, under which the main agent calls it like a tool and keeps the conversation.